Two attestations on claude.ai Security posture controls, one saved with a written answer and one without, cannot be told apart on that point from Compliance API Activity Feed activities, which omit the text and any sign of it. The endpoint for current results leaves the text out too. The answer in question is what a person types, at 2,000 characters at most, when the page asks a question during attestation, sometimes as a requirement. Security posture stores it with the attestation as its comment.